**When the Claude Desktop on 3P status line updates**

The status line in Claude Desktop on third-party (3P) is one line of an organization's own text above the message box, printed by a program installed on the device. The app runs that program at five moments:

- A session opens.
- Claude finishes a turn.
- A turn's result arrives.
- The user picks another model.
- The app regains focus.

There is no timer, so new data shows only the next time one of these happens.